**Stay signed in** is a button that Claude for Government release 2026.11.24.1 added to the Admin Console and account pages. It is part of a warning shown before a browser session ends, and it appears when the idle timeout is near. The same release made signing in again return the user to the page that they were on.